A wedding-photography studio's album-layout agent keeps notes on each couple's taste. One session never starts working, and the developer rereads its events looking for an error that isn't there.

The notes live in a memory store, which in a Claude Managed Agents (beta) self-hosted sandbox is downloaded to `/mnt/memory/<store-name>/` and synced by the SDK's `EnvironmentWorker` (Python, TypeScript or Go). Mount failures and background-sync failures are logged by that worker and aren't reported to the session, so the worker's logs are the place to look.

The silence fits a known pattern. If a store can't be mounted when the worker claims the work item, the worker fails the item. The session emits no error event and sits `idle` with the `requires_action` stop reason. The worker's log line, such as `cannot create the memory store's folder`, identifies the cause.